**Q: Which document skills come with Claude, and what IDs do I use for them?**

The Claude Skills Cookbook lists four pre-built skills:

| Skill | ID | What it does |
| --- | --- | --- |
| Excel | `xlsx` | Creates and manipulates Excel workbooks with formulas, charts and formatting |
| PowerPoint | `pptx` | Generates professional presentations with slides, charts and transitions |
| PDF | `pdf` | Creates formatted PDF documents with text, tables and images |
| Word | `docx` | Generates Word documents with rich formatting and structure |

The ID is the value that goes in `skill_id` when you request a skill. The cookbook's Excel example, for instance, selects the spreadsheet skill with `{"type": "anthropic", "skill_id": "xlsx", "version": "latest"}` inside the `skills` list of the `container` argument.